**I want to save the generated workflow for code review. Can I ask for it while the run is in progress?**

Hold off until two conditions are met: the run has ended and the session is `idle`. In Claude Managed Agents (beta), the workflow is the program that the agent wrote for your request, and you get it by asking the agent. Once both conditions hold, send a `user.message` that requests the workflow word for word and tells the agent not to begin a new run. This wording covers both points:

```text
Print the workflow that you started the run with, word for word, in one code block. Do not start another run.
```

The `workflow_run.status_ended` event tells you that the run has ended.